A contractor maintaining a theater box office's phone support wants a working copy of an existing library entry for the holiday season. Later she will need to remove items from inside an entry, and she wants to be sure which call does that.

The Asset Library of the Zoom Contact Center API has an operation for each need. The Zoom plugin, a partner-built Claude plugin in Anthropic's knowledge-work-plugins repository, lists them in its Contact Center reference:

```
POST   /contact_center/asset_library/assets/{assetId}/duplicate   duplicateAnAsset
DELETE /contact_center/asset_library/assets/{assetId}/items       Deleteassetitems
```

For the copy she sends POST to the `duplicate` path, with the existing asset's ID as `{assetId}`. For the cleanup she sends DELETE to the `items` path, which deletes asset items. The `/items` ending matters, because DELETE on `/contact_center/asset_library/assets/{assetId}` is a different operation, `deleteAnAsset`, which deletes the asset itself.